# How to follow an event type with `events/poll` in the MCP Inspector CLI

In the MCP Inspector CLI, `--method events/poll` makes exactly one request and does not loop, so your script supplies the loop. These steps follow `deploy.completed` events.

**1. Use a modern connection.** The Events extension (`io.modelcontextprotocol/events`) needs the 2026-07-28 protocol or later. Add `--protocol-era modern`, or set `protocolEra: "modern"` on the catalog entry. If the connection is legacy, or the server doesn't advertise the extension, the run stops with exit `1` and `events_unsupported` before any request goes out.

**2. Make the first poll.** With no `--cursor`, the poll starts from the present moment and returns nothing that happened earlier.

```bash
mcp-inspector --cli https://example.com/mcp --protocol-era modern \
  --method events/poll --event-name deploy.completed --event-arg region=us-west1
```

**3. Save the cursor and send it back.** Each result includes a `cursor`. Store it, for example in `CURSOR`, and pass it on the next call:

```bash
mcp-inspector --cli https://example.com/mcp --protocol-era modern \
  --method events/poll --event-name deploy.completed \
  --event-arg region=us-west1 --cursor "$CURSOR"
```

**4. Time the next call from the result.** Along with the events and the cursor, the output carries `hasMore` and `nextPollMs`. `hasMore` tells the script to poll again right away, and `nextPollMs` tells it when the next poll is due.

**5. Mind the arguments.** An `--event-arg` value is parsed as JSON when it parses and sent as text otherwise, so `region=us-west1` goes out as text. A usage error (exit `1`) results from an unknown event name, a type that was excluded, or a type that doesn't offer poll delivery.